A newer advisor trying to grow her practice remembers clients mentioning money kept elsewhere: a retirement plan left at a former employer, an aunt's estate, a shop about to be sold. She cannot recall who said what, or which deserves a follow-up first.

These are held-away assets, meaning assets a client holds away from the advisor. The `held-away-radar` skill in Zocks Advisor Intelligence, a Claude marketplace plugin for financial advisors, produces a ranked pipeline of such opportunities from the advisor's own recent meetings. The kinds it covers include old 401(k)s, outside brokerage accounts, inheritances, business sale proceeds, real estate and spouse assets. The ranking gives her an order to work through.

To run it she needs the Zocks MCP connection, which links Claude to Zocks' structured meeting intelligence. The skill refuses to run without it, and transcript uploads or other connectors cannot take its place.